**How to compare a web timetable with its printed PDF in a Managed Agents cloud sandbox**

A ferry operator publishes sailing times on a web page and in a PDF leaflet, and the two drift apart. An agent in Claude Managed Agents (beta) can compare them with software that a `cloud` environment's sandbox already includes.

**1. Keep the whole job on `python3`.** That command is Python 3.11. The Python Playwright package is installed for it, and it is the only interpreter with the common libraries pre-installed: NumPy, pandas, Matplotlib, openpyxl, python-docx, python-pptx and pypdf. A quick check:

```bash
python3 -c "import pandas, pypdf, playwright"
```

Python 3.10, 3.12 and 3.13 exist under commands like `python3.12`, without those libraries.

**2. Read the web page through Playwright.** Playwright automates a browser, and here the browser is Chromium. No path setup is needed, because the variable `PLAYWRIGHT_BROWSERS_PATH` already points to `/opt/pw-browsers`. Leave the installed version alone, since another release would expect a browser build that is missing from the sandbox. The Chromium path is `/opt/pw-browsers/chromium`, which is outside `PATH`. Firefox and WebKit are not installed.

**3. Read the leaflet.** PDF work is covered by the Poppler utilities `pdftotext` and `pdftoppm`, by `qpdf`, and by pypdf inside Python.

**4. Compare.** Load both timetables into pandas and list the rows that differ.

**5. Typeset the corrections.** TeX Live is installed, so `pdflatex`, `xelatex` or `latexmk` can produce a clean correction sheet.

Step 2 needs to reach the operator's site, so check the environment's network mode first.